**I assumed PyPI and npm stay reachable even when a Managed Agents environment's network is locked down. Isn't that the default?**

It isn't. With `limited` networking in a Claude Managed Agents environment, egress is denied by default, and the switch for package registries, `allow_package_managers`, starts out as `false`. Registries such as PyPI and npm are permitted once you set it to `true`:

```json
{
  "networking": {
    "type": "limited",
    "allow_package_managers": true
  }
}
```

The field is optional, so leaving it out is valid, but it leaves the default of `false` in place. If the agent's work in the container involves installing Python or Node packages, turn the flag on when you define the environment.